Pushing commits to an attached GitHub repository from a Claude Managed Agents (beta) session works without the token being added inside the sandbox. The same holds for pulling changes and for GitHub REST calls on that repository. These requests leave the sandbox first and receive their credential afterward, on Anthropic's side. The value added is the `github_repository` resource's `authorization_token`, and the piece that adds it is the git proxy.